**Q: I've got a couple of older MCP servers lying around. If I build the Python client from the MCP tutorial, will it refuse to talk to them because the protocol has moved on? And will it hold my newer servers back?**

Neither should be a concern. When the Python client from the Model Context Protocol (MCP) tutorial connects, it uses the newest protocol version that both the client and the server support, so a newer server isn't held to an old version unnecessarily. For older servers, it falls back to the `2025-11-25` handshake.

Make sure the client side is current: this tutorial client requires the Python MCP SDK 2.4.0 or higher and Python 3.11 or higher.